**Building a support bot with tools in PHP on Microsoft Foundry**

*My plan was the Agent SDK, or failing that whatever helper runs tools automatically. We're PHP and our Claude access is through Foundry. What are my options?*

You'll be writing the manual tool loop, meaning your own code handles Claude's tool requests. The Agent SDK is not available for PHP, so the first plan is out on every platform.

Anthropic's PHP SDK does include a tool runner, in beta, called as `$client->beta->messages->toolRunner()`. It sits under `->beta`, and through at least SDK version 1.22.0 `Foundry\Client` has no `->beta`. The Amazon Bedrock client, `MantleClient`, lacks it in those versions as well, so switching from Foundry to Bedrock wouldn't give you the runner.